If evaluation results after a move to adaptive thinking send a developer looking for the old behavior, Claude Sonnet 4.6 and Claude Opus 4.6 allow a return in the Claude API. The developer waits for the current turn to finish, makes the change before the next one begins, and expects one prompt cache miss straight afterward. What gets restored is the fixed thinking budget of the deprecated extended thinking mode, the `budget_tokens` field. Models from Claude 4.7 onward have no such path back.